Halfway through a text-only chat about a leaking faucet, a user of a home-repair app uploads the first photo, and the next call to Claude fails with a 404. The app uses message threads, a beta of the Claude Messages API (header `message-threads-2026-08-12` on every request) in which the server briefly keeps the conversation so that later requests carry only new messages.

The error has `error.details.error_code: "thread_not_found"` and doesn't say why. Adding the first image to a conversation that had none is one cause. Expiry, 5 minutes after the last request, is another. Recovery is a replay: send the full conversation from the app's own copy, photo included, with `system`, `tools` and this field:

```json
"thread": {"type": "create"}
```

The API stores the conversation under the new response `id`, and later turns continue from that `id`.